A new ticket may repeat something already on record, so three places are worth searching before it is sent anywhere, where they are available. Similar open or recently resolved tickets would appear on the support platform, known issues or documentation in the knowledge base, and earlier bug reports or feature requests in the project tracker. Once that check is done, category and complexity decide which team or queue is recommended. Claude is given this order of work by the ticket-triage skill in Anthropic's customer-support plugin.